**Reviewer left a comment on my Claude eval: "what's the provenance of the gold?" What are they asking for, and why?**

They want to know who produced your ground truth, the expected answers used for scoring. It has one of three origins, and the answer should be recorded as a tag:

- human-written
- human-verified
- a model's outputs, along with which model produced them

The third origin changes what your scores mean. Reference-match scoring grades an output by how closely it matches the expected answer. If a model wrote those expected answers, a high score rewards imitating that model, not being right. That is why the tag names the specific model: a reader comparing results needs to know whose outputs the eval rewards resembling.